Some tasks in a Claude Managed Agents session call for more than one agent. The session's agent can delegate to subagents, pass work through workflows, or consult an advisor model, and together these abilities are called multiagent orchestration. When the agent itself writes a program that runs many agents in the background and merges what they return, that program is a dynamic workflow.